**Sign-off checklist for an Activity Feed export run**

Use these checks before marking a run against the Claude Compliance API as finished. The run in view is cursor-driven and starts from a request like this one:

```bash
curl --fail-with-body -sS -G \
  "https://api.anthropic.com/v1/compliance/activities" \
  -H "x-api-key: $ANTHROPIC_COMPLIANCE_ACCESS_KEY" \
  -H "anthropic-version: 2026-10-21" \
  --data-urlencode "limit=5000" \
  --data-urlencode "before_id=activity_01DeFgHjKmNpQrStUvWxYzAb"
```

**Did paging continue until `has_more` was `false`?** The Activity Feed returns every activity at least once when the traversal is paginated correctly. The guarantee rests on that condition, so it is the first thing to verify.

**Does the run log hold five values?** They are the starting cursor, the terminal `last_id`, the number of records exported, the run timestamp, and the `request-id` of the final page. This log is the attestation, since Compliance API list endpoints supply neither a `total_count` nor a checksum.

**Was the run judged on volume?** It should not have been. Activity types matching `claude_*_viewed`, such as `claude_chat_viewed`, track how each app loads data. A stretch with chat messages and no view activities does not by itself indicate missing data. Rely on the traversal and on the overlap or reconciliation pass that belongs to window polling, the alternative pattern that reads fixed `created_at` ranges.

**Is the scope described accurately?** The Activity Feed surfaces administrative and resource events across the organization. Chats, files, projects, project attachments, and local and remote session transcripts come from the separate content endpoints, which serve only Claude Enterprise data.